**Meta-summarization: essential in some cases, optional in others**

Meta-summarization splits text into chunks, has Claude summarize each chunk, and combines the results into a final summary. For a document that fits entirely within Claude's context window, it isn't strictly necessary. It becomes essential in two cases: a document exceeds the context window, or multiple related documents are summarized together. Whichever case applies, the technique often captures additional important details that a single-summary approach missed, so a Claude API developer may have a use for it even when it is optional.